**Q: Is there a Claude plugin for doing SEO work with Ahrefs? What does it cover?**

Yes. The Claude marketplace on claude.com lists a plugin called Ahrefs Skills - Automations.app. Its listing describes twelve read-only Agent Skills for Ahrefs SEO research. The coverage it names spans Site Explorer, Keywords Explorer, Site Audit and Rank Tracker, along with backlink analysis, content gaps and reporting. Among the included skills are ahrefs-api-readiness, ahrefs-backlink-audit, ahrefs-broken-link-reclamation, ahrefs-content-gap, ahrefs-internal-links and ahrefs-keyword-research. The read-only description applies to all twelve skills. The listing offers an "Add to Claude" link.